**A colleague left and we've already removed her from our Claude Team organization. She had a private project we'd like to keep working in. Can any of us open it?**

No. When a project's visibility was set to private, other members of a Claude Team or Enterprise organization cannot access it after the team member has been removed from the account.

Adding her back with the same email address won't recover it either, because previous projects, including private ones, are not restored on re-adding. What remains possible is an export: your organization's Primary Owner can export the removed member's project data and chats. In an Enterprise organization, custom data retention settings may affect that export.